An engineer at a game studio plans to try a throwaway Azure key on the production workspace of a dialogue-writing tool, swap in the real key later, and delete the test one. That plan doesn't work with customer-managed encryption keys (CMEK).

On Claude Platform, attaching a key to a workspace can't be undone. The key can't be removed from that workspace, and no other key can replace it. Claude Enterprise has the same rule at the organization level: once added, the key can't be removed from the organization or replaced.

Deleting the test key would be the costlier mistake. If the key is deleted, Anthropic can't recover the data it protects. The engineer should therefore attach only the Azure Key Vault key that the studio intends to keep. Setup also requires purge protection on the vault, which can't be turned off again.